Access to the Admin API for project tags depends on eligibility rather than on a setting. If a Claude Enterprise organization is eligible for this beta, it already has access, and there is nothing to turn on. Project tags are labels on claude.ai projects, such as `cost_code` set to `CC-4410`, used to group usage and cost in reports. An organization learns whether it qualifies from "Track spend by cost code with project tags" in the Claude Help Center. Setup still needs a tag key, the category being reported on, which an organization owner creates on the tags page in claude.ai.